**Specification: a log formatter for Claude responses that mix thinking and tool calls**

*Scope.* The formatter receives a `Message` from the Claude Python SDK, produced by `claude-opus-5-6` in a tool loop with a `get_record` lookup tool, and writes one line per block. It follows Anthropic's inventory agent, which builds its client with `anthropic.Anthropic()` and uses four types: `Message` for the response, `ToolParam` for the tool, `list[MessageParam]` for the history and `list[ToolResultBlockParam]` for results.

*R1. Request setting.* The caller sends `thinking={"type": "adaptive", "display": "summarized"}`. The `type` value turns on adaptive thinking, and the `display` value gives thinking blocks text for the formatter to read from `block.thinking`.

*R2. Missing thinking is valid.* Claude can omit the thinking block when its next step is obvious. The formatter must accept a response without one, so it may not treat the first block as thinking before checking its type.

*R3. Order.* A response that has a thinking block begins with it. Printing blocks in the order received preserves this.

*R4. Notes before a call.* A remark that Claude makes ahead of a tool call comes as text, or as thinking if it is a progress update. The formatter labels the remark by block type and handles both.

*Reference implementation.*

```python
def log(response: Message) -> None:
    for block in response.content:
        match block.type:
            case "thinking" if block.thinking:
                print(f"[thinking] {block.thinking}")
            case "tool_use":
                print(f"[tool_use] {block.input['id']}")
            case "text":
                print(f"[text] {block.text}")
```

The guard `if block.thinking` restricts the first case to thinking blocks that have text to show.